Anthropic's daily check, part of customer-owned storage in Enterprise Frontier Safeguards (beta), covers two groups of an organization's own buckets: those a workspace uses, and those showing as **Draining**, which a workspace used before and none uses now. Separately, Anthropic checks a bucket before the first workspace starts using it. The daily check has a blind spot: it can pass while the bucket's IAM roles for Transcripts and Safety Cases are failing.